Someone who has the password to a protected PDF and wants a copy without it can produce one from the shell. In the command below, `mypassword` stands for the file's password, encrypted.pdf is the protected document, and decrypted.pdf is the copy with the password removed. Anthropic's pdf skill (anthropics/skills) uses qpdf for this job.

```bash
# Remove password
qpdf --password=mypassword --decrypt encrypted.pdf decrypted.pdf
```